# Worked Example: From an nf-core/rnaseq Run to DESeq2 Results

This example follows the nf-core/rnaseq reference in the nextflow-development skill of Anthropic's Bio-Research plugin. An analyst has two control samples and two treatment samples listed in `samplesheet.csv` and wants to compare the conditions.

The analyst begins with the minimal command for version 3.22.2, which uses the `docker` profile and the `GRCh38` genome:

```bash
nextflow run nf-core/rnaseq -r 3.22.2 -profile docker \
    --input samplesheet.csv --outdir results --genome GRCh38
```

Once the run ends, `results/` holds three folders. Inside `star_salmon/` are `salmon.merged.gene_counts.tsv`, `salmon.merged.gene_tpm.tsv` and the `*.bam` alignments. The `multiqc/` folder contains `multiqc_report.html`, the quality-control summary, and the third folder is `pipeline_info/`.

Of the two tables, the counts file holds raw counts and serves as the input for DESeq2 or edgeR, while the TPM file holds normalized expression. The analyst therefore loads the counts into R with the skill's DESeq2 pattern:

```r
library(DESeq2)
counts <- read.delim("salmon.merged.gene_counts.tsv", row.names=1)
coldata <- data.frame(
    condition = factor(c("control", "control", "treatment", "treatment"))
)
dds <- DESeqDataSetFromMatrix(
    countData = round(counts),
    colData = coldata,
    design = ~ condition
)
dds <- DESeq(dds)
res <- results(dds, contrast = c("condition", "treatment", "control"))
```

The `coldata` data frame assigns a `condition` to each of the four samples. The counts are wrapped in `round()` before they reach `DESeqDataSetFromMatrix`, and the design is `~ condition`. After `DESeq(dds)` runs, the `contrast` argument of `results()` names the `condition` factor followed by `treatment` and `control`.